Claude Code may carry on with an action even though the MCP tool that a hook called reported an error. This happens because a result marked `isError: true` yields only a non-blocking error for an MCP tool hook. Someone who wants such an error to halt the action needs one more setting on the `mcp_tool` handler, and that setting is `onFailure: "block"`.

```json
"onFailure": "block"
```